Following a live stream in the Anthropic CLI (`ant`), with each event visible as it comes in, depends on the output flags given to the `stream` command. Two choices matter: the format should be YAML, and the raw-output flag `-r` should be absent. In practice that means adding `--format yaml` and omitting `-r`. With no `--format` at all, `ant` versions before 2.17.0 open the interactive `explore` TUI for `stream` at a terminal.